**Q: Is there a form to fill out before Claude Opus 5.5 will accept fast mode calls? We're in the Build tier.**

No form is needed. Claude Opus 5.5 comes with a default fast mode rate limit, and that default applies in the Start, Build and Scale usage tiers, so a Build tier organization doesn't have to request access. The same holds for Claude Fable 5.2 and Claude Mythos 5.2. On the Claude API, set `speed: "fast"` on your Messages API request to opt in to the faster, premium-priced output.

The Evaluation tier isn't covered by the default limit. Organizations there can use fast mode with these three models after moving to Start, Build or Scale.